**`BetaSystemMessageParamContentUnion` in the Claude API Go SDK v2**

`BetaSystemMessageParamContentUnion` is the block type for beta system messages in v2 (API version `2026-10-21`). It holds `text`, `tool_addition`, and `tool_removal` blocks, and `BetaSystemMessageParam.Content` is a slice of it. `NewBetaSystemMessage` takes blocks of this type, so a text block argument changes:

```go
// Before
anthropic.NewBetaTextBlock("Be brief.")

// After
anthropic.BetaSystemMessageParamContentUnion{OfText: &anthropic.BetaTextBlockParam{Text: "Be brief."}}
```

Outside beta, `SystemMessageParam.Content` is a `[]TextBlockParam`.